**Tags on TestDino manual cases: they get passed as an array rather than one string, correct?**

Correct, with a condition. The testdino-manual-tests skill, part of the TestDino plugin, tells Claude to send structured arrays for fields like tags when the MCP payload requires arrays. The payload is the data that Claude sends to a tool on the TestDino MCP server. Where an array is required, two tags go in as two separate items of a list instead of being joined into a single piece of text. Tags are the example that the skill names, but the wording "fields like tags" extends the rule to other fields for which the payload requires an array.